The `advisor` setting in Claude Managed Agents gives a session (one run of an agent) an advisor that it can consult mid-turn. The setting goes inside the `multiagent` configuration and has two fields. Its `type` is `"enabled"`, and `model` specifies which model serves as the advisor. The shape, with `model` written in shorthand for the field and its value, is:

```
advisor: {type: "enabled", model}
```